**Where to send a vault credential lookup when using AWS**

The host `aws-external-anthropic.$AWS_REGION.api.aws`, with the AWS region filled in, takes the place of `api.anthropic.com` when a vault credential is read through AWS. The full address is `https://aws-external-anthropic.$AWS_REGION.api.aws/v1/vaults/$VAULT_ID/credentials/$CREDENTIAL_ID`, and the call includes both `anthropic-beta: managed-agents-2026-04-01` and `anthropic-version: 2026-10-21`. This is how the beta Retrieve a Credential endpoint is reached on Claude Platform on AWS.